More than 15 core health and reproductive health indicators can be viewed in offline dashboards that leave data collection at Ministry of Health facilities exactly as it was. The starting point was the Burkina Faso team's list of 15 core indicators, which shaped a customized visualization template delivered as one HTML file. That template was created by the International Rescue Committee using Claude, during its Claude Enterprise pilot.